"Our average gap between orders is longer than the cache lifetime, so caching won't help," concludes the developer of a food-truck ordering assistant on the Claude API. The truck, however, does most of its business in a lunch rush and sits idle for hours otherwise.

Comparing the average gap with the prompt-cache TTL (the time an entry lives) ignores burstiness. The idle hours stretch the average, while rush-hour requests arrive close together and each read refreshes the entry.

Either of two methods beats the average-gap check. With logged request timestamps, simulate a TTL walk: sort them and count a hit whenever the gap to the previous request is less than or equal to the TTL. With only aggregate volume, approximate using Poisson arrivals, hit rate ~ `1 - e^(-lambda·TTL)`, where lambda is requests per second. The truck's server logs timestamps, so the walk applies.